A company that has reached Claude solely through Amazon Bedrock might have no Anthropic organization, yet offering zero data retention (ZDR) to its customers requires one to hold the user profiles it creates later. To fill the gap, have your admin sign up for a free account before anyone requests ZDR access. The option to pick is **Company or organization**, and the place to do it is Anthropic's Verification Portal (https://portal.anthropic.com).